**Server tools billed twice after an unredeemable refusal**

Paying for the same server tools a second time is the consequence of retrying, without a token, a refused Claude request in which those tools had already run. That is the only retry left if the request also forced a tool or set an output format, because both the resent original body and the continued partial response are rejected. An application should drop the token and surface the expense or the error to its caller. The discarded value is the fallback credit token (beta `fallback-credit-2026-07-01`).